**Q: Our team just got Claude Cowork and we're honestly stuck on what to build first. Any advice from people who've done it?**

Jamf software engineer Nick Benyo offered some in his Q&A with Anthropic. He advises leaning into Cowork's interactive elements: the task list, the ask-question feature that pauses for a person's input, and the MCP calls visible on the side. He suggests looking for high-value knowledge work that has structure, meaning a checklist to get through, inputs to collect, data to pull in and outputs to produce. On the first build, Benyo said, "Don’t overthink the first skill. Pick a workflow that’s annoying, structured, and repeatable, and build it."